A team coordinator at a consulting firm wants to see who joined the research group most recently. The developer helping him writes a sort by date, and the date parser crashes on a member whose date is empty.

The roster comes from the Claude API's List Compliance Group Members endpoint, `GET /v1/compliance/groups/{group_id}/members`. Each member in its `data` array carries two timestamps about the membership. `created_at` is when the membership was created, and `updated_at` is when the membership was last updated. Both are date-time strings in RFC 3339 format, for example `2025-03-12T18:22:41.123456Z`, and either one can be null.

To show recent joiners, the developer sorts on `created_at`. She checks for null before parsing either field and lists members with a null `created_at` separately.